Subtitle files at a film festival arrive in bursts, and the TypeScript service that executes the subtitle-checking agent's tools should act only when a run begins. With a Claude Managed Agents self-hosted sandbox, where tools run on your infrastructure, the service can wake on the `session.status_run_started` webhook.

The handler verifies the delivery with `client.beta.webhooks.unwrap(body, {headers})`, acknowledges it, and starts `drain()` as a detached promise, since a session run outlives the delivery timeout:

```typescript
async function drain() {
  for await (const work of client.beta.environments.work.poller({
    environmentId,
    environmentKey,
    blockMs: null,
    reclaimOlderThanMs: 2000,
    drain: true,
    autoStop: false
  })) {
    await client.beta.environments.work.worker({ workdir }).handleItem({
      workId: work.id,
      environmentId,
      sessionId: work.data.id,
      environmentKey,
      workSecret: work.secret
    });
  }
}
```

The poller is non-blocking and stops on an empty queue. `autoStop` is `false` because `handleItem` force-stops the item, and omitting `workSecret` makes sessions with memory stores fail at claim time. Keep the process alive until the drain ends.